A roofing contractor, Hollis, sends out work agreements every week. Some customers sign at once, some need a nudge, and a few jobs fall through after the paperwork has gone out. He wants to know whether Claude has an operation for each of these cases.

The Lumin plugin for Claude lists six tools for signature requests, the requests that ask people to sign a document:

- `send_signature_request_on_lumin`
- `lumin_send_signature_request_from_template`
- `get_signature_request_on_lumin_by_id`
- `remind_signature_request_signers`
- `cancel_signature_request_on_lumin_by_id`
- `lumin_get_signature_request_file`

Two of the names cover sending, one of them from a template. The rest cover getting a request by ID, reminding signers, cancelling by ID and getting the request's file. For Hollis, the slow customer corresponds to the reminder tool and the abandoned job to the cancel tool.